`stream`, `speed`, `fallbacks`, `server_timeout_minutes` and `max_tokens: 0` make up the short list of parameters that the Message Batches API does not support. Async tools are unavailable in batches as well. Apart from such exceptions, nearly every Messages API feature works in a batch request, and that includes most, though not all, beta features.